Order matters when your back end handles the redirect that ends a customer's approval in Linked billing (beta). Establish first that the returning browser is the one that started the flow and that the callback came from Claude, and go no further if either proof is missing or wrong. The proofs are a `state` matching your stored value and an `iss` of `https://identity.anthropic.com/users`. Next, find out whether the approval produced a connection. It didn't if the callback holds an `error` parameter rather than a code.